**Config files written, runner not yet started**

Lena has just written three small config files on a running Linux VM and is ready to launch a Claude Code self-hosted runner for her biotech team. One step comes first. Behind the self-hosted Agent Proxy (public beta), a runner's VM needs kernel settings alongside the runner egress rule that limits its outbound traffic:

- `smc` and `rxrpc` modules blocked, in `/etc/modprobe.d/claude-runner.conf`
- Multipath TCP off, in `/etc/sysctl.d/99-claude-runner-egress.conf`
- kernel DNS lookups off, in `/etc/request-key.d/dns_resolver.conf`

These settings must either be in the VM image, or the VM must be rebooted before the runner starts. Lena reboots this machine and adds the files to the image for later VMs. The egress check script, which tests the runner's network restrictions, checks that the settings are in place.